A managing partner is reading a proposal to bring Claude into the firm's back office. Before agreeing, she wants a plain statement of what would be different for the finance team and for the auditors.

Anthropic's guide "The AI investment firm" states three outcomes of using Claude in fund finance and treasury. The close takes less time. The team can run shadow calculations every period, such as a shadow net asset value (NAV) calculation checked against the fund administrator's. Auditors can trace each figure to its source.

These outcomes follow four use cases in the guide: preparing the month-end close for review; checking the administrator's NAV; recalculating fees, carry, and waterfalls; and tracking margin and cash while supporting regulatory filings. The guide names the close and the shadow NAV as good places to start.